An IT administrator at a logistics firm keeps a runbook that tells staff what to do when they find a flaw in any vendor tool. The row for Claude Code was blank, and a junior engineer had just asked him where exactly a suspected security bug should be sent. He wanted a single link that anyone on the team could paste into a browser.

Anthropic accepts vulnerability reports, including reports about Claude Code, through a submission form hosted on HackerOne, the platform through which Anthropic manages its security program. The address for the runbook is:

```
https://hackerone.com/4f1f16ba-10d3-4d09-9ecc-c721aad90f24/embedded_submissions/new
```

With that entry filled in, the junior engineer opens the link and files the report through the form.